The Meeting SDK macOS 5-Minute Preflight Runbook, a checklist in the partner-built Zoom plugin in the anthropics/knowledge-work-plugins repository, carries a warning about naming: "SDK/API names can drift by version". It therefore says to validate current names against the docs or raw docs before release. The official docs it lists include https://developers.zoom.us/docs/meeting-sdk/macos/, and the raw docs in the repo include `raw-docs/developers.zoom.us/docs/meeting-sdk/macos/`.